**Reviewing our client's handling of thinking blocks for Claude Mythos 5.1. What should I flag?**

On Claude API models with preserved thinking, where replayed blocks are validated through their `signature`, four behaviors deserve attention:

- **Filtering** `thinking` or `redacted_thinking` blocks out of the history.
- **Reordering** them, which the API rejects.
- **Silent retries** that respond to a 400 by stripping the blocks without recording that it happened. The lost reasoning then goes unnoticed.
- **Altered storage**, where thinking text is saved truncated or re-wrapped. That modifies the block itself, and a modified thinking block produces its own 400 error.

The first three are hidden edits to the conversation. For the fourth, make sure the stored block is replayed exactly as received.